**Q: I'm new to Zoom development and can't tell whether I should just hand users a link to the meeting or show the meeting inside my app. Does the Zoom plugin for Claude help with that?**

It does. The `zoom-general` skill, part of the partner-built Zoom plugin in anthropics/knowledge-work-plugins, indexes a guide named "Meeting Links vs Embedding" (`use-cases/meeting-links-vs-embedding.md`). It helps you choose between distributing the meeting's `join_url` and embedding the meeting with an SDK.

Should you decide to embed, the same index has guides by target. "Embed Meetings" covers apps in general, "Web SDK Embedding" covers browser-based web apps, "Electron Meeting Embed" covers Electron desktop applications, and "React Native Meeting Embed" embeds the Meeting SDK into React Native apps.